# Design note: a triage process built on Claude Security

This note describes how a team on Claude Enterprise handles findings from Claude Security, the beta feature in Claude.ai that scans repositories for vulnerabilities. A finding is one reported vulnerability, and a Project is the set of repositories being scanned.

**Queue.** The Project's Findings tab is the list of open work. Reviewers begin with the highest-severity items, as recommended, and move down. Every finding carries its type, severity, affected file and line, description, evidence and reasoning, and a suggested fix. When something is unclear, the reviewer asks Claude about it in the Project's chat.

**Outcomes.** A reviewer can mark a finding as fixed or dismiss it as a false positive, an accepted risk, a duplicate, or for another reason. Reviewers always pick a reason and write a triage note. The note builds an audit trail and gives later reviewers context, and Claude also reads notes on dismissed findings and uses them for the Project. Each finding's History records who changed it and when.

**Standing context.** Facts that the code can't show belong in the Project as notes or documents, such as architecture docs: how the code is deployed, who can reach it, and which risks are accepted. Claude holds this in the Project's threat model, where it influences what gets flagged and how it is rated. The threat model and documents sit on the Resources tab, and editing them is open to people with the Full role.

**Getting findings out.** Three routes carry findings into the team's own tracking and notification systems: the Claude Security API, the Claude Security connector, and webhooks.